**Admin consent tab: revoking tenant-wide write scopes**

The **Admin consent** tab of **M365 MCP Server for Claude** shows the permissions approved for the whole tenant on the remote Microsoft 365 connector for Claude Desktop on 3P. To reach it, open **Enterprise applications** in the Microsoft Entra admin center, remove the application type filter, open the app, and go to **Permissions**. For each write scope in the Microsoft Graph list, select the scope, select **…**, select **Revoke permission**, and confirm. If the tenant allows user consent, also require assignment on the app so that only an administrator can approve its permissions.